A platform engineer reviewing an AI design asks two questions: what stands between a user's message and the model, and how can anyone see afterward what was said? Wondr Health's Wonda, an AI coach powered by Claude through Amazon Bedrock, has an answer to each. An API gateway screens every request, handling authentication, rate limiting and participant data filtering before anything reaches the model. LangGraph handles orchestration. LangSmith captures full conversation tracing, so every interaction is logged and inspectable. Quality is checked as well, by custom automated evaluators that run verbosity checks and content accuracy scoring. Anthropic's case study lists these evaluators and the tracing, along with scored human evaluation rounds, as the means by which Wonda keeps improving.